A developer builds an inventory of the paths used by every credential in a Claude Tag Bundle and finds that some can't be collected. Reading those credentials doesn't show their paths, and comparing the Activity Feed's rule events doesn't help, because such events carry no path text for any credential. This is the expected behavior for a read-only credential: claude.ai is the one place where its paths appear, so that part of the inventory has to come from there. The developer's Claude Tag API access is a beta for Claude Enterprise organizations only.